A regulatory manager at a pharmaceutical company is outlining a phase 3 study and gets stuck on the participant numbers. His usual workaround is to leave a bracketed placeholder in the draft and come back to the treatment arm later.

Claude's Clinical Trial Protocol Draft Generation demo skill handles that step as part of drafting. It uses a statistically significant sample size calculator to determine the treatment arm, alongside its search of FDA guidances and its review of OpenFDA and ClinicalTrials.gov. The result is an initial phase 2 or 3 protocol draft for an investigational drug or a new medical device. The manager can upload `clinical-trial-protocol-skill` in Claude.ai or install it in Claude Code. Since the skill is a sample and only a starting point, he should go through its README.md file before using it.